# Troubleshooting Guide: Errors, Audio and Recording in the Zoom Video SDK for Web

## Reading an error type

The Zoom Video SDK for Web defines `ErrorTypes` as a union of seven strings. Match the value to its meaning first.

| Value | Meaning |
|---|---|
| `INVALID_OPERATION` | The operation was duplicated |
| `INTERNAL_ERROR` | The service is unavailable |
| `OPERATION_TIMEOUT` | The operation timed out |
| `INSUFFICIENT_PRIVILEGES` | Host or manager is needed |
| `IMPROPER_MEETING_STATE` | The caller is not in a meeting |
| `INVALID_PARAMETERS` | The parameters are wrong |
| `OPERATION_LOCKED` | The property is locked |

## If the problem concerns recording

Check the caller's role when a cloud recording does not start, because `startCloudRecording()` on the `RecordingClient` feature client is marked as a host action. The same client offers `pauseCloudRecording()`, `resumeCloudRecording()` and `stopCloudRecording()`. To see the recording state change, subscribe to `recording-change`, which carries `{state: RecordingStatus}`. For individual recording, use `individual-recording-change`, which carries `{state, userId?}`.

## If the problem concerns audio

Four audio events are available, and each answers a different question.

- Was auto-play blocked? `auto-play-audio-failed` fires in that case, and it has no payload to inspect.
- Did the audio state change? `current-audio-change` delivers `{action, source?, type?}`, where only `action` is not optional.
- Is the host asking for unmute? `host-ask-unmute-audio` delivers `{reason}`.
- Who is speaking? `active-speaker` delivers the active speakers as `ActiveSpeaker[]`.